Installing the Claude Slack app for Claude Tag does not grant Claude access to GitHub, Google Drive, a data warehouse or any other system. Credentials for those systems are provisioned separately, by an Owner or a Claude Tag admin of the Claude organization. They live on Anthropic's side rather than in Slack, so the Slack admin's approval of the install doesn't include them.